A manufacturing firm has chosen its new plant supervisor, and Renaud, the HR business partner, must draft the job offer in Greenhouse and get it signed off by the right managers. One of the usual approvers recently changed teams, so the group needs adjusting as well.

The official Greenhouse MCP server lets Claude work on offers and approvals. According to its Claude marketplace listing, Claude can create and update offers, run approval flows, and manage approver groups. Renaud can ask Claude in plain language to create the offer, change the approver group, and run the approval flow. If a detail of the offer changes later, Claude can update it. Among the server's listed tools is `create_approval_flow`.